An engineering lead named Devon wants five teammates to try Claude Code through the Claude desktop app. Two of them have Pro subscriptions, while the other three have only used an API key from the Anthropic Console in their scripts. Devon asks who can simply install the app and begin.

The standard route, installing the desktop app and starting a session in its **Code** tab, requires a Pro, Max, Ultra, Team, or Enterprise subscription. The two Pro subscribers qualify right away. The other three do not follow that route on the strength of their key alone: using an Anthropic Console API key, or a third-party provider, with the desktop app is treated as a separate exception to the subscription requirement, so Devon needs to look up that exception before setting them up.